When response time grows along with the size of the JSON shape an application requests from the Claude API, the wait may come before Claude has started at all. The API has preparatory work to finish first, and for a big schema that work can lengthen the request. The step is compilation of the JSON output schema, part of how structured outputs (JSON outputs, configured with `output_config.format`) are handled on the platform.